**My understanding is that Azure-hosted Foundry just lags a version, so an older Fable like Claude Fable 5 should work there with the browser toolset even if 5.2 doesn't. Correct?**

Stepping back a version doesn't help. Microsoft Foundry (hosted on Azure) lists no Fable model for the browser use tool: Claude Fable 5.2, Claude Fable 5.1, and Claude Fable 5 are all absent. Its list is made up of Opus, Sonnet, and Haiku models only.

To let a Fable model operate webpages through the Messages API, look at Amazon Bedrock (bedrock-runtime) or Claude Platform on AWS, which both list all three versions. Microsoft Foundry (hosted on Anthropic) is a different entry from the Azure-hosted one, and it lists all three Fable versions too.